# Self-check quiz on Claude Managed Agents sessions

Answer each question before reading the explanation. A session is a single run of an agent in Claude Managed Agents, where Anthropic hosts the agent loop and the agent's tools execute in a sandbox.

**1. A repository mount is misconfigured. At what point does the problem surface, and have tokens been spent by then?**

It surfaces at session creation, and no tokens have been spent. Creating a session resolves its resources, so a bad mount fails there.

**2. True or false: when `sessions.create()` returns, it has provisioned the sandbox.**

False. Creation resolves resources but does not itself provision the sandbox.

**3. An agent runs without async tools. One tool call is paused, waiting for `user.tool_confirmation`, and the application sends a follow-up message. Does the message go through?**

No. Without async tools, the paused call blocks new messages to the session.

**4. The stream delivers `session.status_terminated`. What does the client's event loop do?**

It breaks. Termination is one of two exits from the loop. The other is a `session.status_idle` event with a `stop_reason` other than `requires_action`.

**5. The agent produced a spreadsheet as its deliverable. Which directory holds it, and how does code find it?**

A session's artifacts land in `/mnt/session/outputs/`. Code lists them by scoping the file listing to the session, with `...` standing for any further arguments:

```
files.list({scope_id: session.id, ...})
```